The saas-msa-review skill in Anthropic's commercial-legal plugin tells Claude to work out the company's side of a SaaS agreement before applying the playbook. The company is purchasing-side if the counterparty is a SaaS vendor selling its platform, and sales-side if the company is the SaaS vendor and the counterparty is its customer. When the answer isn't obvious, as in a reseller arrangement or a white-label deal, Claude is to ask. It then reads `### Sales-side playbook` or `### Purchasing-side playbook` from the config and notes the side in the output so the reviewer knows which playbook was applied.